No more than 5-8 drivers belong on a variance waterfall, and anything smaller gets rolled into "Other". Those drivers can be sorted from the largest positive down to the largest negative, or arranged in a logical business sequence. Every bar carries an amount and a short description, a "Total Variance" bar summarizes the net result, and in visual charts favorable items are green and unfavorable ones red. The preparer also confirms that start + drivers = end. Anthropic's knowledge-work-plugins repository sets out these waterfall best practices in the finance plugin's variance-analysis skill.